**A Claude file upload that authenticates with `api-key`**

An `api-key` header, rather than a bearer token, identifies the caller in the curl command below, and the host name begins with the resource name stored in `ANTHROPIC_FOUNDRY_RESOURCE`:

```bash
curl https://$ANTHROPIC_FOUNDRY_RESOURCE.services.ai.azure.com/anthropic/v1/files \
    -H 'Content-Type: multipart/form-data' \
    -H 'anthropic-version: 2026-10-21' \
    -H "api-key: $ANTHROPIC_FOUNDRY_API_KEY" \
    -F 'file=@/path/to/file'
```

Those two traits mark it as the Microsoft Foundry variant of Upload File, the beta Files method of the Claude API.